**Disabling a federation rule for a workspace from the shell**

To disable a workload identity federation rule for a workspace from a terminal, set `FEDERATION_RULE_ID` to the rule's ID and `WORKSPACE_ID` to the workspace's ID. Put an `org:admin` OAuth access token, never an Admin API key, in `ANTHROPIC_API_KEY`, then run:

```bash
curl https://api.anthropic.com/v1/organizations/federation_rules/$FEDERATION_RULE_ID/workspaces/$WORKSPACE_ID \
    -X DELETE \
    -H 'anthropic-version: 2026-10-21' \
    -H "Authorization: Bearer $ANTHROPIC_API_KEY"
```

This command invokes Remove Federation Rule Workspace, a beta endpoint of the Claude API.